**What the engine does with a session resumed by `/resume`**

`/resume` in Claude Desktop 6.28899.6 or later hands a session saved on a Linux or macOS SSH host to the Claude Code engine on Amazon Bedrock, and the engine treats the conversation as its own earlier turns. Like `claude --resume`, it acts on what the file records without asking the user. For example, it sets up the session's scheduled prompts again, so they run when due. Claude Desktop doesn't vouch for what a session file holds, and a user can select a conversation they have never seen by its title alone.